**Spend cap for a Linked billing app**

A spend cap is a customer's limit on how much the developer of a Linked billing app can bill that customer each month. Linked billing is part of the Claude Platform OAuth beta. On the approval page, where a person links their organization to the app, the cap appears under the name monthly spend limit. The rules for caps apply to the person who links and also to the customer's Admin and Billing members in the Claude Console.